**Q: Any cache-safe ways to touch effort on the Claude Messages API? Short answer is fine.**

A: Two. First, setting `output_config.effort` explicitly to the model's default is equivalent to omitting it, so going from unset to the default value doesn't invalidate the prompt cache. Second, on models that support per-message effort, you can carry the effort change in a `role: "system"` message inside `messages`, and the cached prefix stays intact.

Outside those two cases, changing the `output_config.effort` value can invalidate cached message blocks, and on some models the tools and system caches too. Confirm that your model supports per-message effort before relying on the second route.